**Lecture notes: who runs what, and who stores what, in Claude computer use**

*Key term.* A client-side tool is one whose calls are carried out by the developer's application. The computer use tool works this way: Claude requests a screenshot, a click or keystrokes, and the application performs the action on a desktop the developer controls.

*Consequence for storage.* Screenshots and files from a session are captured and kept in the developer's environment. Anthropic does not store them, though it does process screenshot images and action requests in real time as part of the API call. The tool is eligible for zero data retention (ZDR), with restrictions that apply to Covered Models. Its HIPAA status is also eligible. Both statuses concern one endpoint, `/v1/messages` with the `computer` toolset or tool.

*Consequence for engineering.* Someone has to supply the code that touches the machine, called a driver. Two starting points exist:

1. The computer toolset in the Python and TypeScript SDKs, a beta class for `computer_toolset_20260801`. The developer begins from a partner's driver or writes one in either language. Running the loop, and running the approval callback the developer passes, falls to the SDK.
2. A complete implementation built on Docker, in the `computer-use-demo` directory of the quickstarts repository: `github.com/anthropics/claude-quickstarts/tree/main/computer-use-demo`.

*What ownership of the environment does not settle.* Running the desktop yourself does not make every model usable on every platform. The tool is available or in beta on select models only, and each platform publishes its own list, so the chosen model and platform must be checked as a pair.